Anthropic's "Building Effective AI Agents" guide identifies the key challenge of collaborative multi-agent systems, where agents interact peer to peer, as communication complexity and the unpredictability of emergent behavior. It says that frequent communication between agents leads to higher computational costs and greater complexity. It also says that multi-agent systems have emergent behaviors, which arise without specific programming, and that small changes can unpredictably affect how the agents behave.